**`ResultMessage` and the end of the Agent SDK loop**

`ResultMessage` marks the end of the agent loop in the Claude Agent SDK for Python and TypeScript. It contains the final text, token usage, cost and session ID. The loop finishes when Claude produces a response with no tool calls. The SDK then yields a final `AssistantMessage` holding that text response, and the `ResultMessage` follows it. A few trailing system events, such as `prompt_suggestion`, can arrive afterward, so code should iterate the stream to completion.